An October 2026 reliable knowledge cutoff, later than the June 2026 cutoff of Claude Fable 5.1, is shared by two current Claude models. They also have in common a `medium` default effort on the Claude API, adaptive thinking that is always on, 1M tokens of context and a 128K synchronous output limit. Price separates them. At $2 / $10 per million input / output tokens the model is Claude Sonnet 5.6, and at $4 / $20 it is Claude Opus 5.6.